Months ago, someone at a print-on-demand shop switched off the review of agent sessions during a trial run. The shop now wants it back for its design-proofing agents, and the console shows no such page.

On a self-hosted Managed Agents server, the setting to inspect is `risk_detection.serve`. If it is `false`, risk detection is missing from the console. Remove the setting from the settings file, and apply the change.

The shop's stack runs on Docker Compose, which gives it a second place to look. If `.env` sets `CMA_RISK_DETECTION__SERVE`, delete that line and follow the Docker Compose restart step. Any `docker compose up` must run in a terminal with no `ANTHROPIC_`, `CMA_`, `SSL_CERT_`, or proxy variables set, using the `COMPOSE_FILE` value or `-f` options that started the stack.